**Q: I've sat through plenty of automated daily reports that bloat until nobody reads them. How do I avoid that when scheduling one with Claude Tag?**

Name the format in the Slack message that creates the schedule. With Claude Tag, spelling out the shape of a recurring metrics report keeps the post scannable rather than letting it get longer each day. For example:

```text
@Claude every morning at 8, post yesterday's key metrics as a chart with a two-line summary of anything unusual.
```

The format in this prompt is a chart plus two lines, with those lines reserved for anything unusual. That one message sets up the whole recurring report. If the metrics come from a data warehouse like Snowflake or BigQuery, the channel must have a connection to it.